A podcast production tool shows a "working" spinner for as long as its agent's session is active. One afternoon the spinner kept turning, although the agent had stopped responding after an error. The developer had assumed that an active session meant an active agent.

That assumption can fail in a Claude Managed Agents session (beta, header `managed-agents-2026-04-01`) with async tools. In this mode the agent makes tool calls from short scripts that it writes, which lets it work while the calls run. A model refusal or an error can stop the agent while its scripts stay open, and those scripts can keep the session `running`.

The `running` status alone therefore doesn't show that the agent is still working. A client that reads refusals or failed turns from `stop_reason` should also read `stop_details` on idle events, and read `session.error` events.